Marco, a museum's membership coordinator, has visitor counts in a spreadsheet and no database access. His colleague in finance has a connected data warehouse. Both want charts and wonder whether the same tool serves them.

It does, because the create-viz skill in Anthropic's Data Analyst plugin gives Claude three routes to the data. When a data warehouse is connected and the data needs querying, as for the finance colleague, Claude is to write and execute the query and load the results into a pandas DataFrame, a Python table. When the data is pasted or uploaded, as Marco's would be, Claude is to parse it into a DataFrame and clean it as needed, including type conversions and null handling. When the data comes from a previous analysis in the same conversation, Claude is to reference that existing data.